A Docker container or other headless machine has no audio hardware, so a Zoom Video SDK app running there on Linux has to supply its own speaker and microphone in software. The timing matters: both must be in place before the app joins the session. The `video-sdk/linux` skill of the partner-built Zoom plugin (anthropics/knowledge-work-plugins) solves this with a virtual audio speaker and mic, assigned on the session context:

```cpp
session_context.virtualAudioSpeaker = new VirtualSpeaker();
session_context.virtualAudioMic = new VirtualMic();
```